**Q: Has anyone outside Anthropic found that medium effort holds up on Claude Opus 5.5?**

Yes, an early tester at Factory did. Zimu Li, Member of Technical Staff at Factory, said: "Claude Opus 5.5 is the first model we'd default to at medium effort. In our testing it matched Opus 5 on high effort, while using 20 to 25% fewer output tokens." Anthropic quoted Li in a November 12, 2026 article on using Opus 5.5 for knowledge work, alongside its own finding that Opus 5.5 at Medium, the model's default effort level, matched or beat Opus 5 at High on Anthropic's coding and knowledge-work evaluations. The 20 to 25% figure comes from Factory's testing.